An economics teacher wants a wide comparison handout and asks why it came out upright in Word while a colleague's Design version was wide.

The explanation lies in how the `k12-lesson-plan-creation` skill in anthropics/k12-teacher-skills defines pages in `lesson.json`. Each entry in `documents[]` is a full page:

```
{id, audience: teacher|student, eyebrow, title, meta?, theme?, sections[{heading, blocks[]}]}
```

`meta` and `theme` are optional. A document may also carry `"orientation": "landscape"`, and without it the page is portrait. Design pages are laid out wide when it is set, but the Word renderer ignores it, which accounts for the difference she saw.

Inside a page, a section's `heading` is its title and a block's `label` is a short lead-in. A label should not repeat its section's heading, so the task's name goes in one of them, not both.